Token sources for Workload Identity Federation, which swaps an identity provider's JWT for a short-lived Claude API access token, include the following. AWS offers STS web identity tokens. Google Cloud provides Google-signed identity tokens from the metadata server. Microsoft Entra ID supports Managed Identity through the Instance Metadata Service (IMDS). GitHub Actions CI workflows use the Actions OIDC token, and Okta service applications use the client-credentials flow.